**Paused a subagent. Does that also preserve the coordinator's `/workspace`?**

It doesn't. In self-hosted Claude Managed Agents, a coordinator is an agent whose sessions use another agent as a subagent, and pausing the subagent leaves the coordinator's session unpaused. The pause therefore doesn't protect the `/workspace` files of any coordinator that you didn't pause itself. It can still affect that coordinator, though: a pause ends the sandboxes of coordinators' sessions where the paused agent is running a command.

To find the coordinators involved, look for sessions that have the agent in `agent.multiagent` (`Agent.Multiagent` in C# and Go). The list of the paused agent's own sessions leaves these out. Pause each such coordinator, and copy any `/workspace` files that you need to keep.